BM25 (Best Match 25), a lexical search algorithm, ranks sections containing the exact search term above sections that may be semantically related but lack it. In the RAG (retrieval-augmented generation) example of the Claude Academy course "Claude with Amazon Bedrock", a BM25 search for the incident ID "INC-2023-Q4-011" surfaced the Software Engineering and Cybersecurity sections, which discuss the incident. It did so instead of returning unrelated content like Financial Analysis.